A game studio picked a cheap Claude configuration for its quest-dialogue generator after a single passing eval run and skipped the pricier options. The final confirmation run came back far lower.

That is a false pass, the expensive error in an eval-driven cost search over model tiers and effort levels. A pass makes a cell the incumbent and sets c*, the cost other cells must project under to be tried. A lucky pass therefore prunes the true winner. A failure on the tier below says nothing about whether the pass above was real, and the final confirm catches the error only after the pruned cells are gone.

In one measured case, a winner that passed at 11 of 20 at one repeat drew 6 of 20 later on the identical configuration. A pass whose margin is inside the noise bar gets a second run before c* moves.